`This organization doesn't allow signing in without an API key` is a failure that `ant auth login --profile admin --admin` can report during an admin sign-in to Claude Platform. When you see it, rerun the sign-in commands with `--scope "org:admin"` in place of `--admin`:

```bash
ant auth login --profile admin --scope "org:admin"
export ANTHROPIC_AUTH_TOKEN=$(ant auth print-credentials \
  --profile admin --access-token)
```

The token from this sign-in can manage your organization, but it can't call Claude.